**Q: My app calls Claude Opus 4 through the Claude API and every request is failing now. Is this a temporary outage I can wait out?**

No, waiting won't fix it. Anthropic announced on June 15, 2026 that Claude Sonnet 4 and Claude Opus 4 were retired. All requests to either model on the Claude API now return an error, so retrying the same call will keep failing.

The fix is in your application. The model ID is the string that tells the Claude API which model should handle a request, and any application still calling Claude Sonnet 4 or Claude Opus 4 needs a different one. Find where your code or configuration names the retired model and replace that value with the ID of another model.